On an `org_security_control_attestation_updated` activity whose `action` is `renewed` (saved again with the same value) or `lapsed` (ended automatically), `status` and `previous_status` are equal. The Activity Feed of Anthropic's Compliance API also has a rule for the two in sequence. After a `lapsed` activity, saving the Security posture attestation with the same value is recorded as `renewed`. It is not recorded as `attested`.